**I'm getting `invalid_client` from the Asana connection in Claude Code. I may have mistyped the secret. How do I enter it again?**

For an `invalid_client` error with the Asana plugin, double-check the Client ID and re-enter the Client Secret from your Asana OAuth app. To re-enter the secret, remove the server and then run the add command again in your terminal:

```bash
claude mcp remove asana
claude mcp add --transport http \
  --client-id YOUR_CLIENT_ID --client-secret \
  --callback-port 8080 \
  asana https://mcp.asana.com/v2/mcp
```

Substitute the verified Client ID for `YOUR_CLIENT_ID`. Because `--client-secret` carries no value, Claude Code asks for the secret again at a hidden prompt.